Teaching Claude Code how a firm's quants, meaning its quantitative analysts, have worked for decades was the job of a governed skills framework and a core data layer at Man Group. The two were presented as what allowed AI to research, backtest and propose trading signals inside a regulated investment firm. This account comes from Tushara Fernando's session at Code with Claude London, "Building signals that trade themselves."